Switching models in Claude Code, which is done with the `/model` command, leaves the conversation intact. A session can begin on Opus to write a plan and then move to Sonnet to execute it, and Sonnet still sees everything that Opus produced. Wiping the chat history is a separate action performed by `/clear`. The versions available vary by account and over time, and `/model` lists the current ones.